# Worked Example: Preparing for an Adverse Witness with deposition-prep

This hypothetical follows the instructions in the deposition-prep skill from Anthropic's claude-for-legal litigation-legal plugin. Suppose counsel in a contract dispute asks for an outline for a manager at the opposing company, on a matter that has already been through intake.

**Who and why.** Claude is first directed to note the manager's name, role and relationship to the case, and what counsel needs from the deposition. Assume the manager can establish the pivot fact, which is the fact the case turns on. Under Step 1, that becomes the outline's centerpiece.

**Question style.** The manager is adverse, so the skill calls for cross-examination style. Questions are closed and leading, each covers one fact, and together they "build the box." Had the same person been a neutral third party, the skill would prescribe a mix, often open questions for the story and closed ones to pin specifics.

**Documents.** If Everlaw, Relativity or DISCO is connected, Claude pulls what the manager wrote, sent or received, anything naming the manager, and calendar entries and meeting notes with the manager present. The set is ordered by date, and the "hot docs" most important to the theory are flagged.

**Favorable and damaging facts.** The outline locks in good facts ahead of confrontation, using the configured key facts for counsel's side that the manager can establish and supporting documents the manager authored or received. Bad facts are raised with documents in hand. The manager will face those questions anyway, so counsel aims to get its version first and learn the explanation for harmful documents.

**Impeachment.** Because the manager is hostile, Claude also assembles prior inconsistent statements from documents, prior testimony or declarations, along with documents that contradict the expected testimony.